**Searching chats, renaming sessions and answering MCP servers in VS Code**

Searching a chat with Ctrl+F, or Cmd+F on macOS, became possible on December 7, 2026. So did filling in a form when an MCP (Model Context Protocol) server asks for input, having Claude rename a session when asked or after a clear change of topic, and launching a follow-up task suggested by Claude in a new session with a single click. All four came with Claude Code 2.1.339, in the new look of the VS Code extension.